A senior engineer named Tomás is reviewing a pull request from a contractor who added video calls to a fitness coaching app written in React Native. He wants a quick way to check whether the calls to Zoom's video toolkit appear in the recommended order.

The video-sdk skill of the Zoom plugin, a partner-built Claude plugin in Anthropic's knowledge-work-plugins repository on GitHub, gives the call sequence for a React Native app that uses the Zoom Video SDK:

```text
React Native app
  -> initSdk
  -> addListener(EventType...)
  -> joinSession(joinConfig)
  -> helper operations
  -> leaveSession
  -> cleanup
```

Tomás can read the contractor's code against it. `initSdk` comes first, `addListener(EventType...)` second, and `joinSession(joinConfig)` third. Helper operations, which drive media and features, follow the join. The sequence ends with `leaveSession` and then cleanup.